**Replies in Japanese, and control over the file picker**

At a logistics startup in Osaka, Aiko begins every Claude Code session by typing a request to answer in Japanese. She also wants one project to have its own rule on how git-ignored files are treated in the file list that appears after she types `@`.

Two settings from Claude Code 2.1.0, released January 7, 2026, address these. The `language` setting configures Claude's response language, so the daily request can become a saved value:

```json
{
  "language": "japanese"
}
```

The second is `respectGitignore`, which that version supported in `settings.json` for per-project control over the behavior of the @-mention file picker, the list used to refer to a file with `@`. Aiko sets `respectGitignore` in that project's `settings.json`. Her other projects can each make their own choice.